After a month of building a board-game rules explainer in Rust, a hobbyist has a notes file with three entries about the `anthropic` crate. One is something she does not understand, one looks like a defect, and one is an idea for a helper she wishes existed. So far she has only grumbled about them in a chat with friends.

All three have the same destination. For the Anthropic Rust SDK, questions, bug reports and suggestions go in issues on its GitHub repository, `anthropics/anthropic-sdk-rust`. The address is https://github.com/anthropics/anthropic-sdk-rust/issues.

For the suspected bug she can first look at the traffic. The SDK logs through the `tracing` crate, so adding a subscriber such as `tracing_subscriber::fmt::init()` and running with `RUST_LOG=anthropic=debug` shows each request and response. She also notes her crate version, because the SDK is in beta and minor releases before 1.0 can include breaking changes.